# Sender allowlists in Claude Code channels

A channel is an MCP server that pushes events into a Claude Code session that is already running. Channels are in research preview. The Telegram, Discord, and iMessage plugins work as chat bridges, so each needs a rule for whose messages count. All three check direct messages against a sender allowlist, and another person's direct message reaches your session only after you have added that person.

## How names get onto the list

Telegram and Discord start the list through pairing. You send your bot any message, and it answers with a pairing code. Back in Claude Code, you submit the code with the command for that platform:

```
/telegram:access pair <code>
/discord:access pair <code>
```

The command adds your sender ID to the allowlist.

iMessage has no pairing step. A message that you send to yourself bypasses the gate automatically. Other contacts are added by handle, which is a phone number in `+country` format or an Apple ID email:

```
/imessage:access allow +15551234567
```

## What a place on the list grants

Some channel servers declare a capability called permission relay, which forwards Claude Code's permission prompts through the channel so that they can be answered remotely. Where a channel declares it, the sender allowlist gates those prompts as well. Anyone who can reply through that channel can approve or deny tool use in your session, so add only senders whom you trust with that authority.